**RailCore is the official IRCTC integration for Claude, so I can book and pay through it, correct?**

No, on both counts. RailCore, the connector that brings Indian Railways answers into Claude, states that it is independent and is not affiliated with IRCTC or with Indian Railways. It cannot book tickets, cancel them or pay for them. Tickets are booked on IRCTC. What RailCore does is supply information, such as seat availability, fares, train running status and PNR status, which you can use before or after making a booking on IRCTC.